A network administrator at a regional logistics company spends much of each week clicking through the management screens of her company's firewalls. She uses Claude for other work and wonders whether she could operate that equipment through an AI assistant instead. Her hardware is from Palo Alto Networks: PA-Series firewalls, along with Panorama.

The Claude marketplace on claude.com lists a plugin made for this equipment, called PanOS MCP. Its listing describes it with the words "Control Palo Alto Networks PA-Series firewalls and Panorama with AI." Both parts of her setup, the PA-Series firewalls and Panorama, are named there, so the plugin matches what she runs. To get it, she opens the PanOS MCP page at claude.com/marketplace/plugins/panos-mcp and uses the "Add to Claude" link, which opens in a new tab.